**Q: I'm writing a router that picks among Claude models at runtime. Do I really have to scrape the docs to learn what Claude Fable 5.2 can handle?**

Scraping isn't needed. Claude Platform has a Models API, and your router can query it programmatically for the limits and capabilities of Claude Fable 5.2, whose Claude API model ID is `claude-fable-5-2`. For reference, the published figures for this model are a context window of 1M tokens and a max output of 128K tokens, with text and images as input and text as output. Those numbers help a person reading a spec sheet, while the Models API is the route for an application that needs limits and capabilities in code.